Midway through a long run, an operations engineer's virtual desktop stopped responding, and every screenshot afterwards failed. He was using the example driver from the Computer Toolset Quickstart in Anthropic's anthropics/claude-quickstarts repository, and this is its documented behaviour.

The driver has no recovery when the VNC server stops answering. A screenshot waits 10 seconds and then fails, and so does every later one. The way to reconnect is to build a new driver.

A related gap affects long pauses: the driver puts no bound on `wait` and sleeps for whatever duration the model asks.

Both appear on the README's list of what the example leaves out. The README says a production driver needs most of that list, and that the SDK guide it links, the tool helper docs for Python and TypeScript, covers each part.